Every small change to Claude Desktop settings at Viktor's engineering consultancy means editing a device profile and pushing it out again. He would prefer to make changes in a browser but fears losing the controls he knows.

The Enterprise Admin Console, hosted by Anthropic, manages Claude Desktop 3P configuration in place of an MDM profile or a bootstrap server. It sets the same configuration keys as those two delivery methods, apart from the console's limitations, which Viktor should review before moving.

At claude.ai, the settings are under **Organization settings > Desktop 3P**, on seven pages: **Connection**, **Capabilities**, **Connectors**, **Telemetry & updates**, **Limits**, **Appearance**, and **Plugins**. The other pages can be saved only after a connection is saved. The console alone doesn't keep a device on these settings, so Viktor adds the device, network, and provider controls he wants.